When AI makes the act of writing code much easier, attention shifts to everything else involved in producing software and to how those other parts can be optimized. This observation was made during a conversation with Anthropic about autonomous agents and the future of software engineering. It came from Scott Wu, who is CEO of Cognition, the maker of Devin, one of the first AI software engineers.